Execution data from Cucumber Studio's testing platform, covering test runs, test executions, builds and execution environments, is available to AI assistants through six tools:

```
cucumberstudio_list_test_runs
cucumberstudio_get_test_run
cucumberstudio_get_test_executions
cucumberstudio_list_builds
cucumberstudio_get_build
cucumberstudio_list_execution_environments
```

The plugin that supplies this set is Cucumber Studio MCP, a Model Context Protocol server listed in the Claude marketplace.